**Q:** I assumed that with Anthropic's dsar-response skill I could send one complete letter on the deadline and be done. Is that right?

**A:** No. The dsar-response skill, part of the privacy-legal plugin in Anthropic's claude-for-legal repository, sets a "two-letter rule" for every Data Subject Access Request (DSAR). The first letter is a prompt acknowledgment, with a target of same-day to 3–5 days after receipt. The second is the substantive response, which goes out by the statutory deadline. According to the skill, most regimes either require or expect a prompt acknowledgment separate from the substantive response. It therefore treats a single combined letter sent on day 45 as a process failure, even when everything in that letter is substantively correct.